**How Claude Code enforces `cleanupPeriodDays`**

`cleanupPeriodDays`, the Claude Code setting for how many days session transcripts and other application data are kept, is carried out by a background sweep. Claude Code sometimes delays that sweep or skips it, which means files can remain on disk longer than the configured period. When the sweep does remove a transcript, it shows no message. The visible effect is that the deleted session drops out of the `/resume` picker.